**Q: Why does my connector get `application/octet-stream` for some uploads from Claude? My allowlist rejects them.**

Claude takes a file's `mimeType` from the file's name or its first bytes, and it sends `application/octet-stream` for types that it doesn't know. A strict allowlist therefore turns away files that you may want.

Uploads through the experimental MCP extension `io.modelcontextprotocol/files` involve two calls to your tool. The first carries the file's details and no bytes, and the second comes after the bytes have gone to your storage. Accept `application/octet-stream` on the first call. If your tool takes text files, such as JSON, accept `text/plain` there as well. Then check the actual bytes on the second call.